**Our install is on a release older than 3.0.0. Can I compare the certificates myself and revoke any I don't recognize? This is a research preview MCP tunnel in Claude Enterprise, and its page shows a Beta token.**

Leave the certificates alone for now. For a research preview tunnel whose page shows a **Beta token** or says "Use connect tokens for this tunnel", a check on a release before 3.0.0 goes through Anthropic. Ask your Anthropic account team for the check, and revoke no certificate until then.

Revoking a certificate authority (CA) has an immediate cost: requests fail on any install that still uses that CA, until an Owner adds it again or you replace it. A CA whose key could be exposed must never be added again.